**Q: My manager wants to roll back from Claude Sonnet 5 because review recall dipped. The prompt is unchanged and still says "only report high-severity issues." What do I tell him?**

Tell him the unchanged prompt is the likely cause. Recall, the share of real bugs that get reported, can start out lower when a code-review harness tuned for an earlier model runs on Claude Sonnet 5, and this is probably a harness effect rather than a capability regression. Claude Sonnet 5 might follow conservative wording such as "only report high-severity issues," "be conservative," or "don't nitpick" more faithfully than earlier models did. It can find a bug, judge it to be below your stated bar, and leave it out of the report. Revise that wording and measure again before rolling back.